Compaction at a token threshold, a Claude Messages API beta enabled with the `compact-2026-01-12` header and a `compact_20260112` edit, automatically summarizes older context once input tokens reach a configured trigger. The summary is not free. Producing it requires an additional sampling step, and that step is billed and counts toward rate limits. Its tokens are reported as a `compaction` entry in the response's `usage.iterations` array, ahead of the `message` entry for the reply itself.